**Q: I've fetched page one of our Claude Tag channels and now want effective settings. I assume I can add `include_inherited=true` on page two and keep my cursor?**

No. On the Claude Tag beta API's List Slack Channels and List Slack Workspaces endpoints, a `page` cursor resumes only a request with the same `include_inherited` value, so choose the value before the first page and keep it. With `include_inherited=true`, the `settings` of each listed channel or workspace holds what applies there, with inherited values taken into account. That mode has its own failure case: if one of the settings levels could not be read, the request fails with 503 and does not resolve values against that level.